# Briefing: how a subagent's answer reaches the customer

In Anthropic's single-agent-loop-kit, step 4 of the skill turns a subagent into a tool. The subagent's answer then passes several checkpoints on its way to the user.

**One shape for all.** `templates/subagent_response.schema.json` defines what every such subagent returns. The object has four parts: the conclusion, the data it was based on, the actions taken, and confidence or caveats. Events meant for the UI do not belong in it and travel on a separate channel.

**Validation in code.** Before the main agent sees anything, the wrapper tool compares the reply with the schema: every field present, the right types, no extras. An empty reply counts as an error. A reply that fails the schema but still says something goes through marked low confidence, with a caveat that it was not checked. Neither a malformed nor an empty result is handed on as though it were an answer.

**A check by the main agent.** The main agent tests the conclusion against data it can read cheaply, and only then repeats it to the user. A main agent with no data tools has just the evidence inside the result to rely on. Step 4 leaves that as it is, because adding a data tool would be a second change, and lists it among the things skipped.

**A review of the traces.** The change adds two handoffs, one going into the subagent and one coming out. During measurement, the trace of each task that calls the tool is opened even when the task passed. The reviewer asks whether the call held every fact the subagent needed, then counts the caveats in the result and in the customer's reply to see whether the conclusion arrived unchanged. A wording check alone can pass while something has been dropped.